**New here. Does passing `None` in an agent update always mean "delete this"?**

Not always; the effect depends on where the `None` sits. This Python SDK call on a Claude Managed Agents agent (beta) shows three different results:

```python
cleared_agent = client.beta.agents.update(
    agent.id,
    description=None,
    metadata={"team": None},
    multiagent={"type": "multiagent_20261001", "workflows": None},
)
```

`description=None` clears the agent's description. Inside `metadata`, `"team": None` deletes the `team` key, and other keys are preserved. Inside the `multiagent` block, `"workflows": None` resets that setting to its default, and since the default is on, the call turns dynamic workflows on. The third `None` enables a feature instead of removing something.